**How a proxy-side secret can end up at Anthropic**

Anything a Claude Code session reads can travel to Anthropic, such as through its transcript. So a credential is exposed if a service echoes it back in a response, or if a call made with the proxy's cloud identity hands it to the session. Listing an Anthropic host in an entry's `allowed_hosts` is a third route. Outside these cases, the self-hosted Agent Proxy doesn't send Anthropic the secrets from its secrets file or the Google Cloud ID tokens it creates.